An engineer building an internal people directory wants a table with Next and Previous buttons. His first draft sends a page number to the Claude API, as his company's older services expect, and he cannot find such a parameter for listing the people in a Workspace.

The List Workspace Members endpoint (`GET /v1/organizations/workspaces/{workspace_id}/members`) is paginated with cursors. A cursor is the ID of an object that marks a position in the list. Three optional query parameters control the paging:

- `after_id` returns the page immediately after the given object.
- `before_id` returns the page immediately before the given object.
- `limit` sets the number of items per page.

His first request can leave out all three. The Next button then sends `after_id`, the Previous button sends `before_id`, and `limit` matches the number of rows in his table.